After running his notebook end to end, a QA analyst named Arjun scrolls through screens of package installation logs, debug prints and a long error trace before reaching anything a reader would care about. He needs to decide what to hide and what to keep.

The cookbook-audit skill in the anthropics/claude-cookbooks repository, which audits Anthropic Cookbook notebooks, says to remove extraneous output with `%%capture`. Three kinds should go: pip install logs, which are always suppressed; verbose debug statements; and lengthy stack traces, unless the notebook is demonstrating error handling. Relevant output stays visible, namely API responses that demonstrate functionality and examples of successful execution.

Arjun applies `%%capture` to the install cell and the debug cell. He hides the stack trace too, because his notebook is not about error handling, and he keeps the API responses on display.